In a chess-coaching app, Claude reasons at length before commenting on each move. Forty moves in, the developer notices that the reasoning about long-gone positions is still part of the conversation and wants control over how much of it stays.

That reasoning arrives in thinking blocks, and thinking block clearing, a context editing strategy on the Claude API, manages the ones left from earlier turns. Whether it is needed depends on the model. On models that keep previous thinking blocks, they remain in context unless cleared this way. On models that strip them, the API drops them automatically when they are passed back, and they stop counting toward the context window.

One caution applies if the coach calls tools: when posting tool results, the app must include the entire unmodified thinking block that accompanied the tool request, including its signature.